**Q: On Claude Opus 5 we tested cache-refresh pings and saw no savings. We're upgrading to Claude Opus 5.5. Can I assume the same result?**

Retest, because the answer depends on the model. Anthropic compared keep-alive requests (sent with `max_tokens: 1` to refresh the 5-minute prompt cache) against the 1-hour cache duration on an issue-triage job, pausing before 5% and 10% of turns.

Claude Opus 5 showed no measurable difference at either share, which matches your finding. On Claude Opus 5.5, keep-alives cost 8% to 18% less, or about 10% to 15% less once between-session noise was removed. That saving reversed when every turn followed a pause of 6 minutes or more. For traffic that stays on Claude Opus 5 or Claude Sonnet 5, the setting to use is the 1-hour duration.